Priya manages engineering operations and has access to nearly every project and wiki space in her company's Atlassian Cloud site. To save time, she considers letting Claude use her own login, although it only needs the mobile team's project and two wiki spaces.

A dedicated Atlassian account is the right basis for the Claude Tag **Jira & Confluence** connector. The connector can read whatever its Atlassian account can read, so Priya's login would expose everything she can see. She should create a separate account for Claude, for example `claude@yourcompany.example.com`, and add it to the Jira projects and Confluence spaces Claude should reach. That keeps Claude's reach to exactly what she grants. She then creates the connector's API token while signed in as that account, and Claude's calls appear under the dedicated account in Atlassian's audit log.